A moving company's quote agent has one exit rule: stop when a tool call runs out of tokens. A reviewer asks what happens if Claude declines the request, or if the output never fits the required shape.

Those cases have their own `stop_reason` values, and each should end a streaming tool runner loop in the Claude TypeScript SDK (beta, `client.beta.messages.toolRunner` with `stream: true`). `refusal` can cut a `tool_use` block off mid-input, so that turn's tools must never run. `schema_enforcement_failed` means that the output never matched the schema. Both are read after `finalMessage()`:

```typescript
class TruncatedToolInput extends Error {}

for await (const messageStream of runner) {
  const message = await messageStream.finalMessage();
  if (message.stop_reason === "refusal") break;
  if ((message.stop_reason as string) === "schema_enforcement_failed") {
    throw new TruncatedToolInput("output never matched the schema");
  }
}
```

If the loop is wrapped in a retry for unparseable JSON or dropped connections, the `catch` block rethrows `TruncatedToolInput` along with API errors, so that this failure is not re-issued.